**A text box with a system prompt behind it**

Customers type whatever they like into a text box, and your product places its own system prompt ahead of their words before Claude sees them. Under Claude Platform's classification of offerings, those customers are still giving open-ended instructions. Moving the offering into the non-promptable class, where the product reliably restricts the instructions, the output, or both, takes product guardrails that enforce the limit. System prompt wording alone can't earn that label.